**`kubernetes/filesync/Dockerfile`**

`kubernetes/filesync/Dockerfile` defines the container that copies files in and out of Kubernetes sandbox pods for the preview Files API in self-hosted Claude Managed Agents. Run the build in the top directory of the archive for the release that you're running. Set `$REGISTRY`, `$TAG`, and `$PLATFORM` to match how you set them for the other images. One command both builds and pushes the result:

```bash
docker buildx build --platform "$PLATFORM" -f kubernetes/filesync/Dockerfile -t "$REGISTRY/cma-filesync:$TAG" --push .
```